**Which imports do I need to dump Anthropic SDK spans to the console in Python? I keep guessing the wrong modules.**

Three OpenTelemetry modules are involved. `trace` comes from `opentelemetry`, `TracerProvider` comes from `opentelemetry.sdk.trace`, and both `SimpleSpanProcessor` and `ConsoleSpanExporter` come from `opentelemetry.sdk.trace.export`. Run `pip install opentelemetry-sdk` first if your application doesn't have the OpenTelemetry SDK yet. Then build the tracer provider (the object that creates spans and passes them to an exporter), attach the console exporter through a span processor, and register the provider before you use the Anthropic client:

```python
from anthropic import Anthropic
from opentelemetry import trace
from opentelemetry.sdk.trace import TracerProvider
from opentelemetry.sdk.trace.export import ConsoleSpanExporter, SimpleSpanProcessor

provider = TracerProvider()
provider.add_span_processor(SimpleSpanProcessor(ConsoleSpanExporter()))
trace.set_tracer_provider(provider)

client = Anthropic()
```

Calls made through `client` after this point print their spans.